Each time a meal-kit company opens a new regional team, someone follows a wiki page of manual steps to set up Claude workspaces and agents. Steps get skipped, and the regions end up configured differently. The infrastructure engineer wants the setup written down as code instead of as instructions.

Anthropic has an official Terraform provider for this purpose, named `anthropics/anthropic`. It manages Claude Platform resources, workspaces and agents among them, as code. The approach is declarative: the engineer describes the resources that should exist instead of listing actions to perform. She replaces the wiki page with Terraform configuration that uses the `anthropics/anthropic` provider and declares each region's workspaces and agents there. The provider is one of four kinds of official Anthropic tooling, and application code that sends Messages API requests still belongs with a client SDK.